**An inbox of mixed legal files**

One client emails a contract as a Word document, another sends a plain text file, and a third attaches a PDF. Code copied from Anthropic's legal summarization example covers just the last case, because PDF text extraction is what the example demonstrates. Summarizing all three with the Claude API requires converting each format that is expected to arrive, and that responsibility falls on the data extraction pipeline, the stage that prepares text before any prompt is sent.